A bookkeeper returns from leave to a long backlog of bank activity for a bicycle shop. Handling each line separately would take her the afternoon, so she checks whether there is a way to process many at once through Claude.

The tool list for NumbersGame MCP, the Claude marketplace listing that connects QuickBooks Online and Xero to Claude, includes three tools for bank transactions: `approve_bank_transactions`, `book_bank_transaction` and `bulk_book_bank_transactions`. The last is named as a bulk counterpart to the single booking tool, which is the one relevant to her backlog. Two more listed tools carry the same bulk prefix, `bulk_assign_classification` and `bulk_create_transactions`. The list also includes `complete_report_run`. The listing gives these tools by name, so she can confirm from it that bulk booking, bulk classification and bulk creation each have a tool.